A developer of a Rust app that texts laundromat customers wants to prove that Claude's reply gets trimmed and signed correctly. Her workaround is a tiny local web server that returns hand-typed JSON, and she is tired of maintaining it.

Anthropic's Rust SDK (in beta) includes a mock, `anthropic::transport::mock::MockHttpClient`, a stand-in that returns replies queued in advance. It comes with the `test-util` feature:

```bash
cargo add --dev anthropic --features test-util
```

In the test, create the mock, queue a reply, and take a client from it:

```rust
let api = anthropic::transport::mock::MockHttpClient::new();
api.push_message(Message::mock("Your dryer is done."));
let client = api.client();
```

`Message::mock` builds the canned reply and `push_message` queues it. Pass the result of `api.client()` to the code under test in place of the real client.